A long tool-using session on the Claude API can have its context compacted server-side while the SDK's beta tool runner keeps driving the loop of requests and tool execution. The setup has two similarly named parts that share a date. The beta is written with hyphens, `compact-2026-01-12`. The edit is written with an underscore and no separators in the date, `compact_20260112`, and it is placed in `context_management`.